**Before this goes into production: is appending a system message mid-chat still experimental on some clouds?**

No. Mid-conversation system messages, where you add a `role: "system"` message to `messages` instead of editing the top-level `system` field, have stable status on these platforms:

- Claude API
- Claude Platform on AWS
- Amazon Bedrock
- Microsoft Foundry
- Claude Models on Google Cloud, Anthropic managed
- Claude Models on Google Cloud, Google managed

One limit affects Amazon Bedrock. On `bedrock-runtime`, the feature is available through InvokeModel only, not through Converse, so check which of the two your integration calls. You also need a supported model, for example `claude-opus-5-6`. The related ability to add and remove tools mid-conversation is separate and is in beta.